**Feeding Claude's answer straight into a parser**

Code that loads a Claude Messages API reply as data needs that reply to have a known shape, such as an object with one required string named `city`. Describe the shape as a JSON schema and include it in the request. Parse the response's last `text` block only when `stop_reason` equals `end_turn`, since other stop reasons can leave the JSON absent or unfinished. This feature is called structured outputs, and its setting is `output_config.format`:

```json
{"output_config": {"format": {"type": "json_schema", "schema": {"type": "object", "properties": {"city": {"type": "string"}}, "required": ["city"], "additionalProperties": false}}}}
```